**Q: In the prior auth skill's audit document, the diagnosis codes and the procedure codes are both validated through the ICD-10 connector, aren't they?**

A: Only the diagnosis codes are. The Validation Checks part of the audit justification document from the Prior Authorization Review skill (anthropics/healthcare) records three checks, each with a different origin:

- **Provider verification** comes from the NPI MCP Connector and lists the NPI number, verification status and provider details.
- **Diagnosis code validation** comes from the ICD-10 MCP Connector and is a table of ICD-10 codes with descriptions, billable status and validation status.
- **Procedure code validation** comes from the CMS Physician Fee Schedule and is a table of CPT/HCPCS codes with descriptions and validation status.